**A tool call that your webhook handler never hears about**

Picture a service that only wakes when a webhook arrives and then looks for pending tool calls. After async tools are switched on for its Claude Managed Agents (beta) sessions, a call can sit unanswered, since the agent's other work holds the session in a busy state and the notification may not be sent at all. The service has two fixes available: hold an event stream open for the session, or also list events for sessions in the `running` state.